**Handoff memo: registering our iOS sketching app for signing in with Claude**

To the mobile team:

Signing in with Claude lets our users sign in with their Claude accounts. It is a Beta Service, so endpoints, parameters, and behavior can change, and it might not be suitable for production use. The full path has six steps: pick a client type, create the OAuth app in the Claude Console, set up client authentication, write the sign-in code, test, and publish.

We skip the third step. The client type turns on one question, whether the app has a back end, meaning a server that we run. An app with one is a confidential client. Our app runs entirely on the phone, and a desktop, mobile, or CLI app with no back end is a public client. A public client sends no credential, so it has no authentication to configure. One consequence for the roadmap is that Linked billing is closed to us under this type, because only a confidential client can add it.

An Admin of our Claude Console organization opens the OAuth apps page, clicks **Create**, and fills in four values:

- **App name:** what users read when they approve a sign-in.
- **What the app can do:** only **Sign in with Claude for individuals**.
- **Authentication mode:** public client.
- **Redirect URI:** the address in our product that the browser returns to after sign-in. For a connector, this would be an address on its authorization server.

The form also has a checkbox for the Linked Identity Terms, the terms for signing in with Claude. Whoever selects it accepts them on behalf of the whole organization. As a public client, we finish by clicking **Create**. A confidential client would click **Continue** and then **Skip for now**, leaving client authentication for later.